**The closing note of the law-student setup interview**

Anthropic's claude-for-legal repository on GitHub includes a law-student plugin for students from 1L through bar prep. Its first-run skill, `cold-start-interview`, asks about the student's classes, bar jurisdiction and learning style, and collects study materials such as past outlines and graded essays. The answers become a practice profile, a plain text file stored at `~/.claude/plugins/config/claude-for-legal/law-student/CLAUDE.md`.

Once the profile has been written, the skill instructs Claude to close with a note under the heading "Your practice profile learns." Its opening claim is that the profile "gets better as you use the plugins," which presents the file written at setup as a starting version.

One point in the note explains how to interpret a disappointing result. "When a skill's output feels off, that's usually a position to tune," it says, and it adds: "The output will tell you which one." A position here is something recorded in the practice profile. The word "usually" matters, because the note offers this as the common cause of a poor result and does not say it is the only one.

The last lines set expectations on two time scales: "Ten minutes of setup gets you a working profile. A month of use gets you one that reads like you wrote it yourself." Both figures are the skill's own claims, written for Claude to pass along to the student. The first describes what the interview alone produces, and the second describes the profile after a month of use.